**When your connector URL forwards to another host**

A server URL that sends Claude to a different host is one cause of the message "Authorization with the MCP server failed". The fix is to register the redirect's target, not the redirecting address, as the URL of your MCP (Model Context Protocol) connector. You can tell whether this applies by looking for a `3xx` status that points to another host in the output of this command:

```bash
curl -sI https://your-server.example.com/your-mcp-path
```

Claude's connector diagnostic checklist lists this test as "No redirect".